The Justworks Official MCP Server is a listing in the Claude marketplace, published among the plugins on claude.com. It connects a Justworks account to Claude so that a company's HR data can be reached from within Claude. The listing's tagline names the four kinds of data it covers: "Access your company, employee, payroll, and time data". The server lists 24 tools, which are the named operations it offers to Claude.